**Q: After a Claude Security fix ships, is there anything left to do? And can we keep our current issue tracker?**

Anthropic's AI-native SDLC playbook covers both points for Claude Security, the hosted scheduled-scanning service. Once a fix is released to production, add an eval for that vulnerability class to the suite from the playbook's continuous evals play. The configuration that steers the agent is then tested against that class from that point on.

The existing tracker can stay. The playbook advises exporting findings as CSV or Markdown, or using webhooks, so that the organization's tracker and audit systems remain the system of record, where auditors already expect to find them.